**Design questions for AI in spend management, and how Brex answered them**

Brex, a financial platform covering corporate cards, spend management, banking and travel, uses Claude in Amazon Bedrock. Anthropic's case study of the company records its answers to four design questions.

**Add AI features, or rebuild?** Brex rebuilt with AI at the core. Engineering Manager Tim Foster said that instead of making incremental improvements, the team looked at every touchpoint, from employees submitting expenses and managers approving them to finance teams auditing them and overall process optimization.

**Is a model enough?** Brex software engineer Jin Shao said it is not. An effective AI application, in Shao's account, also requires knowledge bases, prompt management systems and robust security controls. Shao said Amazon Bedrock offers these capabilities in one place and so reduces the work of integration.

**Run separate infrastructure, or build on the existing cloud?** Brex built on Amazon Web Services (AWS). Shao credited the streamlined deployment and monitoring in Amazon Bedrock with speeding up development, saying the team can test new Claude models rapidly as they are released and scale its implementation with no separate infrastructure to manage.

**Encode spending policy as rules, or let AI read it?** Brex lets finance teams upload policy documents directly, and the AI interprets them. Translating a policy into technical rules or decision trees is no longer necessary.